**Our Jupyter notebooks go through `nbstripout`, and their diffs are blank in my Claude Code cloud session. I'm guessing that's intended rather than a bug?**

Your guess is correct. Claude Code 2.1.348 changed diff views to show no content for files that the repository's own git filters change, and notebooks under `nbstripout` are the example that Claude Code's changelog gives. The behavior applies to three kinds of session: sandboxed sessions, cloud sessions and Remote Control sessions. It is not specific to notebooks, so other files that the repository's git filters change also show no content in those diff views.